lseg and sp-global are the two partner plugins in the anthropics/financial-services repository, Anthropic's Claude for Financial Services. The lseg plugin works on LSEG data and adds bond RV (relative value), swap curves, FX carry, options vol and macro-rates monitoring. The sp-global plugin works on S&P Capital IQ and adds tear sheets, earnings previews and funding digests.